**Q: Claude's reply stops mid-sentence. No exception. Why?**

Look at `stop_reason` on the Messages API response. If it is `"max_tokens"`, the output reached the `max_tokens` limit set in your request and was cut off there. You can raise `max_tokens` or make another request to continue the response. This Python example sets a very small limit and detects the cutoff:

```python
client = anthropic.Anthropic()
response = client.messages.create(
    model="claude-opus-5-6",
    max_tokens=10,
    messages=[{"role": "user", "content": "Explain quantum physics"}],
)

if response.stop_reason == "max_tokens":
    print("Response was cut off at token limit")
```

No exception appears because the request was processed successfully. If your request enables Resumable Messages (beta), where one turn can span several requests, use that feature's handling for `max_tokens` instead.